Old and new versions of a module will not always produce identical output, and the code-modernization plugin distinguishes two situations. Some fields legitimately vary, such as timestamps and generated ids; Claude may mask those and no others, stating for every mask what it conceals. Other mismatches can be let through only when a human accepts them, and each needs a written reason stored with the case. Under the `modernize-transform` command, that reason goes in the case's `approvedDifference`.